**Finding an MCP tunnel's domain and token in the Claude Console**

Without programmatic access, no setup container retrieves an MCP tunnel's details, so the first step of the manual Docker Compose install happens in the Claude Console. On the tunnel detail page, **Domain** shows a value shaped like `abcd1234.tunnel.anthropic.com`, and the eye icon next to **Token** fetches the tunnel token for copying. The remaining steps for this Claude Platform research preview feature read the two values from the shell, under the names `TUNNEL_DOMAIN` and `TUNNEL_TOKEN`:

```bash
export TUNNEL_DOMAIN=YOUR_TUNNEL_DOMAIN_HERE
export TUNNEL_TOKEN='eyJ...'
```